The "> Render" toggle is a feature of the full report viewer in the claude-api skill's eval hill-climbing workflow for Claude apps. It appears automatically on fenced code blocks tagged `html`, `svg` or `json` in an assistant turn's `content`, so the runner writes nothing extra to make rich response content viewable. A trace turn like this one gets the toggle:

```json
{"role":"assistant","content":"```svg\n<svg>...</svg>\n```"}
```

The toggle is suppressed on any turn that has its own `attachments` list, and the lite report does not render artifacts at all.